A lab-automation assistant on `claude-opus-5-6` monitors a plate-reader job that has hung. The developer set a ten-minute cap and expected the agent to give up, yet it goes on waiting in round after round.

With async tools on the Claude Messages API, the cap sits on the wait tool:

```json
{ "type": "wait_20261101", "name": "wait", "max_wait_seconds": 600 }
```

The limit for leaving a `wait` call unanswered is the smaller of `max_wait_seconds` and the `timeout_seconds` in that call's input. With 600 and 120, it's 120 seconds. With neither set, there's no limit, so the application should consider one of its own. The API enforces neither value.

This limit covers one wait only, and the model can call `wait` again. It puts no deadline on the job, whose call keeps its `running` status. To give up on a call that never finishes, the application has to end that call.